Roughly 20 requests a day came in from finance, legal, marketing and operations teams once Claude skills could be seen inside one Italian payments company. The CFO was among the requesters, seeking access to skills for financial analysis. Several business units also took up Claude Cowork organically. Anthropic's case study reports this expansion outside engineering at Satispay, noting that it surprised even CTO Fabio Rapposelli.